For a bug triage agent that labels incoming tickets, a developer needs one small function that answers yes or no: did the safety system decline this turn? The agent runs on Managed Agents, where refusal handling is always on and in beta on the Claude API and Claude Platform on AWS.

A refused turn ends with a `session.status_idle` event, and two of its fields matter. The turn was refused if `stop_details.type` is `"refusal"` or if `stop_reason.type` is `"refusal"`. One match is enough. In Python, with the idle event parsed into a dictionary:

```python
def was_refused(idle_event):
    details = idle_event.get("stop_details") or {}
    reason = idle_event.get("stop_reason") or {}
    return details.get("type") == "refusal" or reason.get("type") == "refusal"
```

The `or {}` guards against a `null` `stop_details`. Joining the tests with `and` would miss refusals, because a refused turn can report `"end_turn"` as its stop reason or have no details.